**Preventing duplicated work on a human-agent team**

Duplicated work is what a team gets when it lacks role clarity. For a team about to add AI agents, the preparation is to put ownership in writing, stating who is responsible for what and listing the agents along with the people. In the organizational checklist for multiplayer AI, part of Claude Academy's course "Building Effective Human-Agent Teams," this step appears as "clear owners, agents included."